Restricting which hosts the web tools reach can be done directly in the Claude Console's agent form for Claude Managed Agents, which provides controls for allow lists and block lists. Capping the text that `web_fetch` adds to context, or giving `web_search` an approximate location, takes a different route: set `max_content_tokens` and `user_location` by opening the agent's **Raw** view.